`--model`, `--max-tokens` and `--message` are the flags passed to `ant messages create`, which sends a message to Claude from the terminal and prints the JSON response:

```bash
ant messages create \
  --model claude-opus-5-6 \
  --max-tokens 1000 \
  --message '{
    role: user,
    content: "How do bees communicate?"
  }'
```

The command belongs to the `ant` CLI, the command-line tool for the Claude API. Authenticating with an API key does not remove the need for the tool, so install it first in that case as well.